**If our bucket fails, does the clock on lost data start when we notice, or earlier?** *Enterprise Frontier Safeguards on Claude Platform on AWS.*

Earlier: it runs from when the data was sent. While your bucket isn't working, Anthropic can't write data to it. About 1 day after that data was sent, Anthropic deletes whatever it hasn't recovered. Suppose the failure begins at noon and you discover it at midnight. The data sent at noon has then already used up roughly half of that day.

Tell your Anthropic account team as soon as you notice that the bucket has stopped working, rather than waiting until you have fixed it. Enterprise Frontier Safeguards is in beta.